Get Connector Request Block (`GET /v1/organizations/connector_request_blocks/{directory_connector_id}`) returns `404` when the directory connector named in the path is not blocked for the organization. In that case there is no Connector Request Block, the object that stops members from asking for a connector, to retrieve. The status has other causes too, such as leaving out the header `anthropic-beta: ce-connectors-2026-09-16`. The endpoint is in the Claude API's beta Connectors API, open only to Claude Enterprise organizations, not to Claude Platform (Claude Console) organizations or those with HIPAA readiness enabled.